Three values are needed to place a piece of live text in Claude Managed Agents event deltas (beta): the fragment, its content block, and its message. The fragment sits at `delta.content.text`, beside a `delta.content.type` of `text`. The block position is `delta.index`, and the message is identified by `event_id` at the top level. All of them arrive with `delta.type` set to `content_delta`, as in this line from the wire:

```text
event_delta     {"event_id": "sevt_01abc...", "delta": {"type": "content_delta", "index": 0, "content": {"type": "text", "text": "..."}}}
```

The event that bundles these fields is `event_delta`.